The server that bridges Slack and a Claude Managed Agent has to know the IDs of its agent and environment. In the Slack × Claude Managed Agents quickstart, `src/resources.ts` looks them up in `claude-lock.json` and uses `CLAUDE_*_ID` as a fallback for anything the file lacks an entry for. The IDs get into that lockfile when both resources are created, which happens after the user has seen a plan and approved it. The command responsible is `ant apply agents environments`.